**Q:** I'm getting a new laptop. Do my designs and decks in Claude Desktop on third-party (3P) get included in an export or import? What about the brand folder I added?

**A:** Designs and decks are included on recent enough versions. The automatic import of earlier third-party sessions includes them in Claude Desktop 7.37095.0 or later, and a Claude Desktop export includes them in 18.19841.0 or later.

Your brand folder is a design system, the set of colors, type, logos, and rules that Claude follows. Both the automatic import and the export leave out design systems that you added on the computer, so add it again on the new laptop.